**Two situations that change how an end customer is onboarded**

An end customer may pass Claude along to its own customers, or a platform's product may give its users no ability to prompt the model. Either situation departs from the standard onboarding steps for Enterprise Frontier Safeguards (EFS, in beta) on Claude Models on Google Cloud (Google managed). In the first, the platform turns to the customer eligibility rules. In the second, it follows the separate rules for products whose users cannot prompt the model.